On Google Kubernetes Engine (GKE), the `cma-sandboxes` Helm chart for Claude Managed Agents (beta) requires GKE 1.35, or 1.36.3-gke.1767000 or a later 1.36 version. It also requires a maintenance exclusion that blocks minor version upgrades, since sandboxes can fail after an automatic upgrade to the next minor version. The exclusion lasts at most until support for the cluster's minor version ends. Upgrade the cluster yourself before then, using the "Upgrading a GKE cluster" steps in the chart's install guide on GitHub.